A Google file or calendar that a user cannot already access in Google Workspace stays out of reach through Claude as well, since Claude mirrors the permissions of the one Google account the user authenticated with. Claude reaches into that account's mail, calendar, or Drive only after an explicit question or requested action that needs the information, and it takes the minimum required. These access rules govern Claude's Google Workspace connectors, which cannot be used until the user has authenticated directly with Google.